**We want Managed Agents on infrastructure we operate. Is there such an offering?**

*Our team already uses Anthropic's hosted Claude Managed Agents. Can the server side be something we run ourselves, and who do we talk to about it?*

Yes. Self-hosted Claude Managed Agents is a server that you run yourself, and its API is the same one that the hosted Managed Agents service has. Your code calls it with the official SDK, cURL, or the `ant` CLI, using your server's address and its server API key.

Access has to be granted. Contact your Anthropic account team to request it. If you belong to a Claude Console organization that already has access, sign in to the Claude Console at https://platform.claude.com and switch to that organization.